Suppose an MCP server sits in `100.64.12.0/22` and others sit in `10.0.0.0/8`. For the Claude Enterprise MCP tunnel stack's `mcp-proxy` to reach all of them, both ranges must be listed, with the new one kept as narrow as possible. Docker Compose installs take the lines at the top level of `config/mcp-proxy.yaml`, and Helm installs indent them under `gateway.config` in `values.yaml`. The result must have just one `upstream` key, and the ranges take effect after the change is applied. The list is `upstream.allowed_ips`:

```yaml
upstream:
  allowed_ips:
    - 10.0.0.0/8
    - 100.64.12.0/22
```